Before her sister adds a new tool to Claude for their jewelry shop on Etsy, Priya wants to know what it contains and what outside service it talks to.

The marketplace listing for Product Pricing for Etsy answers this under "What's included." There is one connection, Makebox, which connects to `mcp.makebox.ai`. There are also five skills, each meant for a particular kind of seller question:

- `calculate-etsy-fees` for the fees and profit on an order by country
- `explain-etsy-bill` for the charges on a payment account or monthly statement
- `free-shipping-price` for a price with shipping included
- `offsite-ads-check` for the effect of the Offsite Ads fee
- `price-for-target-profit` for the price that earns a chosen profit or margin

Priya can now tell her sister that Makebox is the connection named in the listing and that the five skills all concern Etsy pricing and fees.